Trusting an organization is the fallback option for the Claude API restrictions on Claude Managed Agents (beta) cloud sandboxes with `limited` networking. Moving a restricted call out of the sandbox comes first. If the call can't be moved, check whether you can trust the Claude organization that owns its credential. Keys and access tokens from trusted organizations don't count as another organization's, except on calls that trigger a Claude Code routine.